**Export**, in Claude Desktop's configuration window (Developer → Configure Third-Party Inference…), is the way to use a configuration on another device. It acts on the named configuration currently selected in the window. The app also keeps its own saved configuration files, but these should not be copied to a different device or to another user account; export the configuration instead.